**Paying for a full pass on miswired plumbing**

Finding a wiring bug after every case of a Claude API eval has run means that a whole paid pass was spent on it. Most such bugs, though not all, can be exposed beforehand for a few minutes of work. Send one input that deserves a near-perfect score and one that deserves to fail through the complete pipeline. The first is the oracle run and the second is the null-baseline run.